# Design note: planning for bootstrap server outages in Claude Desktop

**Context.** Claude Desktop can fetch each user's configuration from a bootstrap server, an HTTPS endpoint that the organization hosts. The app keeps the full response in memory only and doesn't save it for the next launch, though crash-reporting files can hold values from it. An outage therefore has two different effects.

| Moment of the outage | Effect |
| - | - |
| App already running | The app keeps its in-memory response and retries. Active users are not disrupted until they relaunch. |
| App launching | The user stays in the degraded sign-in state until the server recovers, unless the device can use its own inference connection. On 3.6556.1 or later, existing tasks, Code sessions, projects, and scheduled tasks remain listed. |

**Decision 1: redundancy instead of caching.** The endpoint runs across several replicas or regions behind a load balancer, and a database that stores the configuration gets a read replica. Caching responses is rejected as an availability measure because each response belongs to one user and carries credentials.

**Decision 2: whether devices carry their own inference connection.** On 3.6556.1 or later, this choice decides what scheduled tasks do after a launch during an outage. Without a complete connection, they wait for the server's configuration, and each task that missed a run then runs once. With a complete connection, due tasks run on it, but without connectors, restrictions, and other settings that only the server sends. Version 20.12914.0 or later allows three failed tries first (about two minutes), and earlier versions don't wait. The exception is a connection that differs from the server's on 20.24353.0 or later, where tasks don't run until the server supplies a valid connection.

**Consequence.** Any restriction that must cover those runs is also set in the device's configuration.